Delegation cannot extend web access in Claude Managed Agents multiagent sessions (beta). When a subagent calls `web_search` or `web_fetch`, a domain blocked by the subagent, by any agent that called it or by the coordinator's current settings stays blocked, and a domain must be on each of their allow-lists to pass. This is the layering rule for domain lists: `allowed_domains` lists intersect and `blocked_domains` lists union.